The team behind a customer-support chatbot had an admin loosen the rules for API keys so their setup script could run. Inviting members with a Console Admin API key now works, yet other steps of the same script still can't complete with that key.

The admin turned on **Allow API keys to perform sensitive actions**, which opens up Claude Admin API requests that change access, weaken protections, or move data. It doesn't open all of them to a Console Admin API key, because that key doesn't belong to a user or service account. Even with the setting on, it can't:

- set a workspace's External Storage or human review
- add, change, or delete an OpenTelemetry destination, or change which workspaces it covers
- send the `data_controls` requests

Those steps need an access token. For a tool limited to API keys, a personal key or service account key scoped to the organization works.